An inventory agent for a chain of bike shops runs on Claude Haiku 5.5 and has two open tickets: poor prompt cache hit numbers and earlier reasoning going missing. The developer plans two separate projects.

They are probably one problem. Claude Haiku 5.5 has preserved thinking, a Claude API check that invalidates `thinking` blocks when the `system` prompt, the set of `tools` or earlier messages differ from what each block's `signature` recorded. Most edits that invalidate thinking also restart the prompt cache. Fixing the edit, such as a system prompt re-rendered on every call, usually shows up in cache-hit numbers too.

The two disciplines are very nearly the same. A harness that is already append-only for prompt caching, adding new content only at the end, pays nothing extra for preserved thinking. The developer can start by finding the edits to already-sent content.